**CSV import for project tag values: who and where**

CSV import is the way to add many values to a project tag key at once. An organization owner runs it from the tags page in claude.ai, `https://claude.ai/admin-settings/tags`. A tag key is a category, such as `cost_code`, by which a Claude Enterprise organization classifies the usage and cost of its projects. The import replaces a series of calls to the beta Admin API, where each request adds only one value. Imported values can be seen by everyone in the organization and therefore must not be sensitive.